**Worked example: a customer sets up its own EFS bucket for a Claude provider**

Suppose a company offers Claude to its own customers, and one customer will hold the Amazon S3 bucket for Enterprise Frontier Safeguards (EFS) in its own AWS account. The work is split between the two.

Before anything is applied, the customer sends the company three items: its AWS account ID, the bucket's name and the AWS region. The company registers the bucket. It also supplies the Anthropic organization id and has the customer's user profile ID, which begins with `uprof_`.

The customer places the Terraform file, unmodified, alone in a directory, uses Terraform 1.5 or later with AWS provider 5.x or 6.x (`>= 5.0, <= 6.75.0`), and runs it with credentials for the account that will own the bucket:

```bash
terraform init
AWS_REGION=us-east-1 terraform apply -var "bucket_name=<bucket name>" \
  -var "organization_id=<organization id>" -var "region=us-east-1" \
  -var "user_profile_id=<user profile ID>"
```

The bucket name is the one given to the company, and it has 3 to 63 lower-case letters, digits and hyphens with a letter or digit at each end. The `organization_id` value is copied exactly as received. It is an Anthropic identifier, so the customer's AWS Organizations id would leave Anthropic unable to use the roles.

The last variable narrows trust. With `user_profile_id` set, the bucket's IAM roles accept only the calls Anthropic makes for this customer. Its default is empty, and in that state the roles accept calls for the whole organization, which can include the company's other customers. The customer passes it on every apply unless its copy already has the value written in.

Afterwards the customer tells the company that the apply is done, and the company, not the customer, presses "Test setup" in the Claude Console.